A non-blocking note replaces the finding when a change to the Anthropic Terraform provider falls under an allowed case, meaning an error moved from apply to plan or a break that comes with a state migration. The note has three parts: the case that applies, the evidence the pull request shows for each of its conditions, and the `breaking-changes` CI job findings that the change accounts for. No finding is filed for the change itself, under REVIEW.md in anthropics/terraform-provider-anthropic.